**Q: We enabled the one model our developers pick in our AWS account, yet a self-hosted session still errored out with a message naming some other model. How many models do I have to turn on?**

More than the visible one. A Claude Code session in a self-hosted environment (public beta, Team and Enterprise plans) that calls Amazon Bedrock or Google Cloud's Agent Platform can fail on a message when your cloud account doesn't serve a model it needs, and the error names that model. Enable three groups:

- every model your developers are able to choose
- the background model, described under "Pin model versions" for your provider
- the classifier model that auto mode uses

Because you're on Amazon Bedrock, also allow each of these models in your IAM policy.